**Claude Tag: warehouse metrics in a channel thread**

Claude Tag is the product that a team adds to a channel as @Claude. When it is connected to the team's data warehouse, it answers requests for a metric directly in the thread where the request was made, and it delivers the number as a chart while the discussion is still under way. The person asking does not need to write SQL. Anyone in the channel can make the request, provided the warehouse connection is in place.